**Design note: numbered references for a document Q&A interface built on Claude**

**Goal.** The application sends documents to Claude on Google Cloud's Vertex AI and displays the answers. Users should be able to see exactly where in those documents Claude found its information. Claude's citations feature supplies that data, and displaying it makes the application more transparent and easier to trust.

**Interaction.** The answer text carries numbered references such as [1] and [2]. Each number links to detailed citation information. When a user hovers over or clicks a number, a panel shows which document and which pages Claude referenced.

**Mapping citation fields to the panel for PDFs.**

- The heading uses `document_title`, which is the title the developer assigned to the document.
- The link to the underlying file uses `document_index`, which identifies the cited document when several were provided.
- The page line uses `start_page_number`, the page on which the cited text begins, and `end_page_number`, the page on which it ends. The panel prints them as a range.

**Handling plain text documents.** A plain text document produces `CitationCharLocation` objects, not page locations. These objects give character positions within the text. For such documents the panel drops the page line, and the interface instead highlights the sentences or paragraphs found at those positions.

**Consequence for implementation.** The rendering component needs two paths, one driven by page numbers for PDFs and one driven by character positions for plain text. The numbered markers in the answer look the same in both cases.